**Choosing an authorization example for an MCP server**

Which authorization example fits an MCP server depends on what has to be added. For OAuth login through the authorization code flow, the example to read is `oauth`. If the server must accept machine-to-machine OAuth, where client credentials are used, `oauth-client-credentials` shows it. Where one tool should demand a different scope from another, `scoped-tools` applies. These live under `examples/` in modelcontextprotocol/typescript-sdk, the repository of the MCP TypeScript SDK, and each can be run as a server with its client.